An operations analyst, Kofi, has been asking Claude one small lookup question after another and pasting the answers into a document. After a dozen rounds he still lacks a full picture of his industry's suppliers, and he wonders whether Claude can do the whole sweep at once.

Claude's research feature fits this job. It is optimal for comprehensive information gathering that requires five or more tool calls over 1-3 minutes, where a tool call is one action Claude takes, such as running a search. Web search, by contrast, is best for straightforward factual queries that can be answered with one or two tool calls.

The number of lookups gives Kofi a simple way to decide. A single fact about one company is a web search question. A broad supplier survey needs many lookups, so he uses research and allows for the 1-3 minutes.